**`ant beta:vaults:credentials create` and the limits of `ant apply`**

`ant beta:vaults:credentials create` is the Anthropic CLI command that adds a credential to a Claude Managed Agents vault, and an SDK can do the same job. It is needed because `ant apply`, which syncs resource files from a repository (`ant` 2.18.0 or later), treats a vault as a container only. The vault file creates the vault and renames it, while the credentials inside are never read or diffed. Credentials are one of three things that `ant apply` does not manage. The other two are uploaded files and sessions.